Claude Pro, Max, and Ultra subscribers who pay for use past their plan's limits with usage credits have a setting for each of three needs. To bound the total spent in a month, they set a monthly spending cap. For a notification as they near their usage credit limits, there are usage alerts. To have credits bought automatically once the balance falls under a level they choose, they enable auto-reload, which is offered only on the web.